To let someone know that their Claude Managed Agents session has gone idle, have Anthropic notify your webhook endpoint, then fetch the session, since the payload holds only the event type and resource IDs. With the Python SDK (beta), where `data` is `event.data` from the verified event and `notify_user` is a function you write:

```python
session = client.beta.sessions.retrieve(data.session_id)
notify_user(session)
```

Run these lines when `data.type` equals `session.status_idled`, and subscribe the endpoint to that type in the Console.